AnythingMCP is a Claude marketplace plugin whose ready-made connectors let Claude use business APIs as tools. For payments and finance, its listing names Mollie, GoCardless, Adyen, Wise, Stripe, Bundesbank and VIES VAT validation. For CRM and sales, it names Pipedrive, Zoho, Close, Attio, Apollo and HubSpot. Each of these is one of the plugin's 180+ connectors, which the listing says are added with one click.